The earlier-turns rule for Claude Sonnet 5.6 applies when a Messages API request sends `thinking` blocks back to the model. These are content blocks that the model returned in a previous response. The rule requires that everything positioned before those blocks stays unchanged. A request that edits earlier turns and still includes the thinking blocks that follow them can return a 400 error from Claude Sonnet 5.6.